**`headersHelperArgs` (Claude Desktop on 3P)**

`headersHelperArgs` is a list on a `managedMcpServers` entry that supplies arguments to the headers helper, the executable named in `headersHelper` that prints a server's request headers. Each item is one argument, and the items are passed in order. The key has no default. Secrets don't belong in it, since arguments are visible in the app log and to other processes on the device. A Claude Desktop version that doesn't read this key runs the helper with no arguments.

```json
"headersHelper": "/opt/corp/bin/corp-sso-token",
"headersHelperArgs": ["first-argument", "second-argument"]
```